**Why a new hire can't open a personal Claude account with a work address**

A new employee who creates a Claude account with an email address on the company's verified domain may be sent straight through single sign-on (SSO) to the company's Claude Enterprise workspace, without ever receiving a personal account. That routing applies to new accounts on the domain from the point at which the Enterprise organization has enabled domain capture, the irreversible setting under which non-Enterprise accounts cannot exist on that domain.